A developer on a very large repository wrote a small script that supplies file suggestions to Claude Code, and added logging to see when it's called. Working in the desktop app, he types `@` to reference a file and the log stays empty. The list also ignores his setting about Git-ignored files.

In a local session of Claude Desktop's Code tab, the `@` file picker builds its own file list. For that reason it doesn't run the command set in `fileSuggestion`, and it doesn't read `respectGitignore`. Editing either key won't change what the Code tab's picker shows, because the Code tab replaces the terminal interface. His script isn't wasted: both keys still apply when he uses Claude Code in the terminal, so he can leave them in his settings.